**Which OTel exporter variables are off limits in Claude Code's project and local `env`?**

On Claude Code v2.1.282 or later, `.claude/settings.json` and `.claude/settings.local.json` can't set the OpenTelemetry variables that decide where telemetry goes:

* The exporter selectors `OTEL_LOGS_EXPORTER`, `OTEL_METRICS_EXPORTER`, and `OTEL_TRACES_EXPORTER`. The value `none` is the exception and still applies, because it turns an exporter off.
* `OTEL_EXPORTER_PROMETHEUS_HOST` and `OTEL_EXPORTER_PROMETHEUS_PORT`.
* `OTEL_EXPORTER_OTLP_*` variables whose names end in `_ENDPOINT`, `_HEADERS`, `_PROTOCOL`, `_CERTIFICATE`, `_CLIENT_KEY`, or `_INSECURE`.

The OTLP rule covers both the generic form, such as `OTEL_EXPORTER_OTLP_ENDPOINT`, and the per-signal form, such as `OTEL_EXPORTER_OTLP_METRICS_HEADERS`. Put your collector's address and headers in the shell, user settings, or managed settings, where Claude Code accepts them.